**When "Refusing to send credentials to non-https token endpoint" appears**

This Claude Code error comes after the browser step of an MCP OAuth sign-in has already succeeded, and it comes again whenever Claude Code refreshes the server's token. It occurs on the v2 runtime.

```text
Refusing to send credentials to non-https token endpoint 'http://192.168.1.50:8123/oauth/token'. OAuth token requests MUST use TLS (localhost / *.localhost / 127.0.0.1 / ::1 are exempt).
```

At sign-in, `claude mcp login <name>` prints the text after `Couldn't complete authentication for "<name>":`. The `/mcp` command shows it under the server's menu.